Copy Any Design, WeInc's plugin in the Claude marketplace, reproduces specific visual elements of the design it is given. WeInc's listing names them as the sections, grid, spacing, type, colours, corners, shadows and phone layout. The rebuilt site keeps those elements the same and is filled with the user's own name and words.